# A walk through the opening sections of MODERNIZATION_BRIEF.md

In the code-modernization plugin from `anthropics/claude-plugins-official`, the modernize-brief command takes `<system> [target-stack]` and condenses the contents of `analysis/$system/` into one document. A steering committee approves that Modernization Brief, and the build commands execute against it. An omitted target stack is taken from `INTENT.md`, or else recommended from the assessment. The first four sections run as follows.

1. **Objective.** A single paragraph says what the system moves from, what it moves to, and why now.

2. **Target Architecture.** The end state appears as a Mermaid C4 Container diagram in which every service, data store and integration is named. A table then maps each legacy component to its target component(s).

3. **Phased Sequence.** Each phase opens with a `#### Phase N — <name>` heading. Under it come `Command:` (exactly one of `/code-modernization:modernize-transform`, `-uplift` or `-reimagine`), `Modules:` (ids exactly as in `topology.json`), `Scale:`, `Risk:` (a level with the top 2 risks and mitigations), and checkbox lists for `Entry criteria:` and `Exit criteria:`. The shape is fixed because the build commands and the progress pane read it. Scale is S, M, L or XL, tied to the phase's share of the assessment's complexity index; it compares phases and says nothing about time, and the brief gives no person-months, weeks, dates or delivery estimate.

4. **Business Walkthroughs.** Non-technical approvers read this part. Every persona flow under `flows` in `topology.json` gets a short table of persona, business-language description, implementing legacy modules, and the phase replacing each. When no flows exist, the command has Claude derive 2–3 from the entry points and mark them as needing confirmation by a subject-matter expert (SME).